**Q: My test script clicks through the web MCP Inspector to connect, pick a tool, fill in arguments and open the widget. Can one URL do all of that?**

A single deep link takes the MCP Inspector straight to a rendered MCP App widget (MCP Apps are tools that carry a UI widget):

```
http://127.0.0.1:6274/?serverUrl=<encoded url>&transport=http&autoConnect=<TOKEN>&openApp=<tool>&appArgs=<base64url(JSON)>&autoOpen=<TOKEN>
```

`serverUrl` holds the encoded server URL, `openApp` names the tool, and `appArgs` is the tool's arguments as base64url-encoded JSON. Both `autoConnect` and `autoOpen` must equal the Inspector's session token. The token is required on `autoOpen` because that parameter fires a tool call straight from the URL, so it needs the same gate as `autoConnect`.